**I run marketing for a small company and came across the Markifact AI search plugin in the Claude marketplace. Since it runs in Claude, I'm guessing it only looks at what Claude says about us. Is that right?**

No, the coverage is wider than Claude alone. According to Markifact's listing for AI Search Visibility by Markifact, its AI Search Visibility MCP checks how five services answer about your brand: ChatGPT, Gemini, Perplexity, Claude and Google AI Mode. Claude is where you use the plugin, and it is also one of the five services whose answers get checked. The other four on the list are checked in the same sense, for how they respond about the brand. Markifact presents this check as part of a plugin meant for measuring and improving AI search visibility in Claude.